**Decision guide: is this change allowed in claude-code-playground?**

Anthropic's DevRel team maintains anthropics/claude-code-playground, a GitHub repository of Claude Code setups, skills and demos. Its `CLAUDE.md` file gives Claude instructions for working in it. The questions below cover common choices and how that file settles them.

**Can a file be held to a looser standard because it has not been published yet?**
No. The repository is described as destined to be public, and every file is to be handled as though publication had already happened.

**A demo needs a package. Where do the manifest and lockfile go?**
They go in the demo's own folder, along with its dependencies, scripts and instructions, because each entry must be self-contained. The repository root is off limits for new dependencies, package manifests and tooling.

**Should the commit message say which model helped, or end with a credit line?**
It should do neither. The instruction reads: "Do not add attribution trailers or model identifiers to commit messages." An attribution trailer is a line at the end of a commit message that credits an author or tool.

**The entry is finished. How does it get into the repository?**
It goes in through a pull request, and a maintainer reviews that pull request before it merges.

**Would it be acceptable to automate publishing?**
No. Adding anything that publishes entries automatically is forbidden, whether it takes the form of a workflow, a hook, a script or a scheduled task.

**Can someone outside Anthropic submit an entry?**
The README says that outside contributions are not accepted yet, and that outside issues and pull requests may be closed without review.